**New to this. If I deploy a Claude Enterprise MCP tunnel to Kubernetes with a setup token, where do the generated keys end up, and who can see them?**

They end up in a Kubernetes Secret. With the setup token option, the install begins by running the setup component, the part of the tunnel stack that can create a certificate authority (CA) and a server certificate for the proxy. It writes its CA and that server certificate into the Secret named `mcp-tunnel`. As a result, the CA key is readable by anyone who can read Secrets in that namespace. If the CA key must stay out of the deployment, choose the "Your own server certificate" option instead, in which you issue and renew the certificate yourself.